A member's request for more usage can still show `pending` after an admin script has given that member a larger limit. In the Spend Limits API for Claude Enterprise, this follows from using `POST /v1/organizations/spend_limits`, which writes the member's override without resolving the request. To raise the limit and mark the request `approved` in one step, send the new `amount` to `POST /v1/organizations/spend_limit_increase_requests/{id}/approve`. The per-user spend limit row it writes is the one a direct set would write. Approval requires the `write:spend_limits` scope on an Enterprise Admin API key.